**Case study: three data needs in a trip-planning app built on Claude Platform**

A small team was adding tool use (function calling) to a travel planner and mapped each outside dependency to a Claude Platform feature before writing code.

**Current travel news.** They chose web search, a server tool, which means that Anthropic runs it. One request is enough when it is the only tool in play: Claude performs the search on Anthropic's infrastructure, and the cited results are part of the same response.

**Destination weather from the team's own service.** This became a `get_weather` client tool, run by their application. Here a single request yields only Claude's `tool_use` block, the structured call. The application has to fetch the forecast and send it in a second request as a `tool_result` block before Claude can give the traveler an answer. The team first sketched this exchange by hand, then counted five more in-house functions on the roadmap and switched to the tool runner. With it, the SDK runs their tools and returns the results to Claude automatically, so they no longer write the request, run and result cycle themselves.

**Hotel data behind a partner's MCP server.** The partner exposes its data through the Model Context Protocol (MCP). An engineer proposed building an MCP client and found that the Model Context Protocol's own guide at modelcontextprotocol.io covers that work. The team only needed to reach an existing server, and Claude Platform's MCP connector exists for that purpose, so they selected the connector.

**One item left open.** The planner offers web search and client tools together. Server tool results come back directly unless Claude calls the server tool in the same group of parallel tool calls as a client tool, so the team added that mixed case to its test list.